Open chats for Model Context Protocol (MCP) interest groups, where participants discuss and describe problems that the protocol should address, are publicly available. The project may keep some channels private for certain communications alongside those open ones. The place to find the public conversation is the Discord server that the MCP project maintains, reachable at https://discord.gg/modelcontextprotocol.